Arize AI and Braintrust are both partner platforms for Claude's OpenTelemetry tracing. Arize AI is a unified observability and evaluation platform for AI, while Braintrust is an active observability platform for agents. Either can receive traces, the full records of individual requests, that the Claude API and the Anthropic SDK generate. Delivery uses the OpenTelemetry Protocol (OTLP).